Ask a family-tree research assistant about a great-grandmother's birthplace, and its first move is a request to list its saved notes, although the developer never wrote that rule. This is expected with the memory tool on the Claude API, which lets Claude keep files under `/memories` between conversations. Listing the tool in `tools` makes the API add its own system prompt instruction, beginning "IMPORTANT: ALWAYS VIEW YOUR MEMORY DIRECTORY BEFORE DOING ANYTHING ELSE." Step one of that protocol is to check for earlier progress with the `view` command. This Python request triggers it:

```python
client = anthropic.Anthropic()

message = client.messages.create(
    model="claude-opus-5-6",
    max_tokens=2048,
    messages=[{"role": "user", "content": "Where was my great-grandmother born?"}],
    tools=[{"type": "memory_20250818", "name": "memory"}],
)
```

The reply from `claude-opus-5-6` ends with a `tool_use` block such as `view /memories`. The application runs that operation and returns a `tool_result` block. The developer doesn't send the instruction.